Setting up a video player or embed, creating a live job and managing its schedule, and asking for video or account analytics are all tasks that a Brightcove user can carry out from Claude. Players and embeds can be both created and configured, while live jobs and schedules can be created and managed. The piece that makes these requests possible is the Brightcove MCP server, listed in the Claude marketplace under the name Brightcove.